**The endpoint shows something no stored activity explains**

A `failed` status with a `null` `current_value` from the Compliance API's Security posture endpoint, with no newest stored activity valued `control_failed`, means an attestation as Failed is missing from your store. Apply the placeholder rules for stand-in records, then take one action when the status changes from `failed`. That is row 11 of the daily check. Likewise, a present `attestation` with nothing stored for its control, or with every activity predating `attested_at`, goes to the placeholder rules as row 10. Look into is the verdict for each.